**Edge case categories in the Browser Use Demo test suite**

The Browser Use Demo test suite in Anthropic's claude-quickstarts repository groups its edge cases into five categories. Boundary conditions include empty values, single item collections, None values and 100k+ character messages. Type mismatches include wrong types and missing or extra fields. State inconsistencies include tools referenced but not in session_state and corrupted state. Error conditions span import, asyncio, environment variable, lambda evaluation and Base64 decode errors. Performance edge cases include 1000+ message histories, content nested 100+ levels and circular references.